**`input_schema` for the Claude Agent SDK's `@tool` decorator (Python)**

`input_schema` is the argument that tells the Claude Agent SDK's `@tool` decorator what inputs a custom tool takes. In Python it has two forms. The first is a dict that maps parameter names to types, which the Agent SDK converts to JSON Schema:

```python
{"latitude": float}
```

The second is a full JSON Schema dict, used when the tool needs enums, ranges, optional fields, or nested objects.